**Q: If a coworker connects Find Your Great to Claude, could they pull up my data? And if I connect it myself and change my mind, how do I undo that?**

The connector's Claude marketplace listing says a coworker's connection cannot reach your data. According to the listing, every Find Your Great tool is scoped to the account that authorized the connection, "so it can never read another member's data." The same limit applies to your own connection, which is tied to your account. To undo it, go to Settings → Connections, where you can revoke access at any time.